Generating a random tag for each Claude call seemed tidy when a beekeeping-advice app was first written in Python. Those home-made tags are not the identifier that Anthropic support asks for, though. The Claude API already assigns a unique request ID to each response.

For a successful call, the Anthropic Python SDK puts it on the response object as `_request_id`:

```python
client = anthropic.Anthropic()

message = client.messages.create(
    model="claude-sonnet-5",
    max_tokens=1024,
    messages=[{"role": "user", "content": "Hello, Claude"}],
)
print(f"Request ID: {message._request_id}")
```

When the API returns an error response, the name loses its leading underscore: the SDK error exposes the ID as `request_id`. Any other response header, such as `anthropic-organization-id` or `anthropic-workspace-id`, is read with `with_raw_response`. The app can store the real ID beside each answer and quote it when contacting support.